**Decision guide: shaping and observing Claude's instructions in Claude Code**

Instructions reach Claude from the system prompt, from CLAUDE.md and rules files, and from skills. Claude Code 2.1.69 (March 5, 2026) touched each of these. Choose by goal.

**You want the built-in commit and PR workflow instructions gone.** Use the `includeGitInstructions` setting or the `CLAUDE_CODE_DISABLE_GIT_INSTRUCTIONS` environment variable. Both were added in 2.1.69 to remove those instructions from Claude's system prompt.

**You keep system prompt text in a file.** Pass it with `--append-system-prompt-file` or `--system-prompt-file`. Interactive sessions can use these flags. The documentation had said print mode only, and it was clarified with 2.1.69 to state that they work in interactive mode.

**Your skill needs to mention its own folder.** Write `${CLAUDE_SKILL_DIR}` in the SKILL.md content. The variable, new in this release, lets a skill reference its own directory.

**You want to react when project instructions load.** Attach a hook to the `InstructionsLoaded` event, which was added to fire when CLAUDE.md or `.claude/rules/*.md` files are loaded into context.

**Your hook needs to know which agent is involved.** Read the two fields added to hook events: `agent_id` is provided for subagents, while `agent_type` is provided for subagents and for `--agent`.

**Your status line should show the worktree.** Status line hook commands gained a `worktree` field when running in a `--worktree` session. It holds the name, path, branch and original repo directory.